**The tool search tool**

The tool search tool is a server-side tool in the Claude API. With it, Claude dynamically discovers tools from a large library, so the full set of tool definitions does not have to be loaded into the context window. It is meant for applications that have many tools but where only a few of them are relevant to any given request.